**One `tools` entry lets Claude run code**

To have Claude write Python, run it on Anthropic's infrastructure and answer from the output, a Messages API request needs just one more item in its tools list. A Python program can define the list once and hand it to the request with the argument `tools=TOOLS`:

```python
TOOLS = [{"type": "code_execution_20260120", "name": "code_execution"}]
```

That single dictionary, with the name `code_execution` and a versioned type, enables the code execution tool. Copy the type value from the Tool reference, which lists the versions that are current.